A ticket at an escape-room booking company reads "provision storage bucket, then bring our own encryption key," and it has stalled on the bucket. The team runs on Claude Models on Google Cloud (Anthropic managed), where that dependency doesn't exist: a customer-managed key (CMEK), a company-held key that Anthropic uses to encrypt the company's data, works there without a bucket. Setup begins in the Google Cloud console, from which the developer opens the Claude Console. Next come the steps for using one's own key in the "Add cloud resources" procedure. The person doing this needs `roles/claude.admin` in place of Organization Admin. If the company later runs a product on Claude Platform on AWS, these steps don't carry over, because that platform has its own procedure, "Set up CMEK on Claude Platform on AWS." Attaching a key is permanent.